**I've never signed up with Zillow. I heard I can still use the Zillow plugin in Claude without registering. Is that true?**

That's correct. The Zillow listing in the Claude marketplace on claude.com ends its description with the sentence "No Zillow account required." The listing makes that statement about the plugin in general and attaches no exceptions for particular features. The features it describes include searching U.S. homes and rentals, getting property details by address, viewing Zestimate home value estimates (Zillow's estimates of what a home is worth), and calculating affordability and monthly mortgage payments. The listing page has an "Add to Claude" button for adding the plugin.